Listing packages in an environment's `packages` setting (`Packages` in C# and Go) has a network cost under `limited` networking in Claude Managed Agents (beta). It requires a setting that exposes all repositories and paths on `github.com`, `gitlab.com`, and `bitbucket.org`, places where the public can post content and where code in the sandbox can send files. That setting is `allow_package_managers` (Java, PHP: `allowPackageManagers`; C#, Go: `AllowPackageManagers`). With no packages listed, the recommended value is `false`.